**Linked Billing on the Claude API: An Introduction**

Linked billing is an arrangement in which a product built on the Claude API charges a customer's usage to that customer's own Claude Platform organization. The customer does not paste an API key into the product. Anthropic announced on November 17, 2026, that the feature is available in beta.

Two organizations take part: the product's organization, which belongs to the builder, and the customer's organization, which can be billed. Both of them must pay Anthropic directly, and the customer's side must consent to the link. Consent comes from a person who holds the Admin or Billing role in the customer's organization, and that person gives it on a page hosted by Anthropic.

The beta applies to requests sent to `/v1/messages` and `/v1/chat/completions`. Message Batches cannot bill the customer, and neither can billable code execution. Anthropic also notes that some other things aren't supported during the beta.

An approved link does not move all of a product's traffic onto the customer's bill. Who pays is decided one request at a time, and the product makes that decision. Its choice has a boundary: a customer may be billed only for requests that the customer directs. A single product can therefore pay for some requests itself and charge others, those directed by a linked customer, to that customer's organization.